For `schema_compilation_rate_limit_exceeded`, the error raised when an organization exhausts its JSON output schema compilation time on Claude Opus 5.6 or Claude Sonnet 5.6, the general remedies are to retry later or to send fewer different schemas. Some environments call for another step. On Amazon Bedrock, on Vertex AI, with HIPAA readiness, or with a customer-managed encryption key, the error is more likely even with a single schema, so send more slowly.